While trimming configuration for a car-rental damage-report tool, an engineer wonders which lines the token-fetching helper really needs, and whether deleting the "keep running" line would stop renewals.

The tool reaches the Claude API through Workload Identity Federation, using spiffe-helper to fetch a JWT-SVID, the signed identity token that SPIRE issues. Its `helper.conf` looks like this:

```text
agent_address = "/run/spire/sockets/agent.sock"
cert_dir      = "/var/run/secrets/anthropic.com"
daemon_mode   = true

jwt_svids = [{
    jwt_audience       = "https://api.anthropic.com"
    jwt_svid_file_name = "token"
}]
```

`agent_address` points at the SPIRE Agent socket. The `jwt_svids` entry requests the token: `jwt_audience` is always `https://api.anthropic.com` for the Claude API, and `jwt_svid_file_name` names the file written under `cert_dir`. The line `daemon_mode = true` only states the default explicitly. spiffe-helper already runs in daemon mode without it and refetches the token before expiry.